A developer wants to move her service to a newer release of the runtime it already uses, and she expects the plan right away. The modernize-brief command in the code-modernization plugin first requires `DELTA_CATALOG.md`, the catalog of version deltas, whenever the target is a newer version of the same stack. Such an uplift's phase order is decided by those deltas, above all by whether the existing tests can even run on the target runtime. Phasing without the catalog "is planning blind."

If the file is missing, Claude produces it first, either with the version-delta-analyst agent or by running this command through its delta-catalog step:

```
/code-modernization:modernize-uplift $system <source> $target_stack
```

Claude waits for the result and never ends its turn while an agent is still running. It never writes the brief before the catalog exists and does not guess at deltas.